**A 400 `invalid_request_error` after upgrading an executor**

Upgrading the executor, the model that consults an advisor, to Claude Fable 5.2 or Claude Mythos 5.2 while the advisor stays on Claude Fable 5.1, Claude Mythos 5.1 or another model produces a 400 `invalid_request_error`. The fix is to set the advisor's `model` to `claude-fable-5-2` or `claude-mythos-5-2`, the only two accepted. A Claude Managed Agents agent with an advisor needs that second update too when its own model changes. The underlying rule, that an advisor be at least as capable as its executor, belongs to the advisor tool (beta).